Architecture, exact contracts, failure modes and acceptance criteria expressed as checks all get settled before implementation in Thinh Le's Harness Loop plugin, and project facts that remain unknown are resolved at the same point. This is the technical design stage, the second of five in the loop, and the role agent that owns it is the `architect`.